**Cleaning up and switching Claude-managed worktrees**

So that `git worktree remove`/`prune` could clean them up, Claude Code 2.1.157 started leaving the worktrees that Claude manages unlocked after the agent finishes. A second worktree change in the same version concerned moving from one Claude-managed worktree to another while a session is under way, which became possible through `EnterWorktree`.